**Batch action: order, halt, and complete replies**

A batch action occurs when Claude returns several member calls of the computer use toolset (`computer_toolset_20260801`) in a single turn. Models that use the toolset, such as Claude Opus 5.5 on the Claude API, plan each call on the assumption that the calls before it succeed. Your application therefore follows the order of the blocks in the response and executes nothing further after the first failure. The unexecuted blocks can't be dropped: each still gets its own `tool_result`, marked `is_error: true` and holding the halt text "Not executed: an earlier computer action in this turn failed."